**Q: "This organization has reached its limit of 5 gateways. Remove one to connect another." How do I make room in Claude Tag, and what if the entry I want gone belongs to an old authorization server?**

Open the **Federated agent access** page in the Claude Tag admin settings. For a gateway you no longer use, click **Remove** in its row of the **Gateways** table. An authorization server's audience address (its **Issuer URL** value or token endpoint) also occupies a row there, and freeing it takes two steps in order:

1. Click **Remove** in the server's row of the **Authorization servers** table.
2. Remove its address from the **Gateways** table.

You need to be an organization Owner or have full Claude Tag management permission.